**We never turned on the compaction beta. So the rule about homemade summaries breaking thinking blocks doesn't affect us, right?**

It can still affect you. The rule depends on whether the prefix check runs, and on-demand compaction plays no part in that. The prefix check is how Claude models with preserved thinking, Claude Fable 5.1 for example, verify a returned thinking block against the conversation that produced it.

Suppose your code replaces older messages with its own summary and keeps some later turns that hold thinking. Wherever the check runs, that thinking fails it, whether you use on-demand compaction or never call it. The messages the thinking followed are gone, and that is the cause. Having the Claude API write the summary is the way to keep the thinking valid.